**The container my spawn script started shut itself down once the session was handled. I expected it to wait for the next one. Crash?**

That exit is the intended behavior. In the sandbox-per-session pattern of Claude Managed Agents (beta), a sandbox launched by a spawn script serves one session. Its entrypoint, `ant beta:worker run`, reads the session details from environment variables at startup, handles that session, and exits.

Picking up further work is the job of the poller on the host, which you start with `ant beta:worker poll --on-work ./spawn.sh`. The poller calls your script once for each work item that it claims, and the script launches a fresh sandbox each time. That sandbox can have its own filesystem, resource limits, and network controls.